**Q: What is Nomura Research Institute actually doing with Claude?**

Nomura Research Institute (NRI), a Japanese consulting and IT solutions firm, uses Claude to automate the analysis of complex Japanese documents for its clients. According to Anthropic's customer case study on NRI, the firm accesses Claude in Amazon Bedrock, with AWS as the partner. The clients served by this work are in the financial, manufacturing and distribution sectors. The main application described is a document review system for Japanese business documents that contain specialized terminology, such as financial documents. Anthropic's case study says the deployment delivers measurable time savings and accuracy improvements across multiple industries.